**Q: A friend mentioned there's a grocery delivery add-on for Claude. What is it called, and how would I get it?**

One that fits the description is Shipt, a plugin listed in the Claude marketplace at claude.com/marketplace/plugins/shipt. The listing sums up Shipt in a single line: "Groceries and more, delivered same-day from your favorite local stores." That wording is the listing's own description of the service. To get the plugin, go to that marketplace page and use the button labeled "Add to Claude", which opens in a new tab.